**Picking up the thread after a break**

Amara, a support engineer, gets pulled into calls all day. She has been jotting notes on paper about what Claude Code was doing so that she can resume when she gets back to her terminal.

Claude Code already covers this with its session recap, a one-line summary shown when she returns to the terminal after a few minutes away. The setting `awaySummaryEnabled` controls it. The key is a Boolean accepted in any settings file (user, project, local or managed). It is unset by default, which leaves the recap on, so Amara needs no configuration. To state it explicitly, she can write:

```json
{
  "awaySummaryEnabled": true
}
```

A value of `false` removes the recap. One exception matters if she runs Claude Code in non-interactive mode: Claude Code never shows the recap there.